**Q: I believe on-chain wallets go to Tres without any `platformKeys`. Have I got that right, and what fields are sent?**

You have. The `tres-wallets-upload` skill, part of the TRES Finance plugin for Claude Code, notes that `platformKeys` is not included for on-chain wallets. Each wallet passed to the `updateBatchInternalAccounts` mutation, which the skill calls through the TRES MCP, carries five fields:

```json
{
  "name": "Treasury Hot",
  "identifier": "0xABCD...",
  "parentPlatform": "ETHEREUM",
  "tags": ["defi", "treasury"],
  "enforceCollectTransactions": true
}
```

Here `name` is the wallet's label, `identifier` is its address, `parentPlatform` is the network as a `ParentPlatform` enum value, and `tags` is a list of strings. The last field, `enforceCollectTransactions`, is set to `true`.